A mobile-screen mockup generator built on Claude logs far more than grades: the grader's comments, response time, a picture of the result and the whole conversation. Its developer keeps these in side files. Claude Platform's hillclimb eval report lets each `RepResult` (one repeated run, in the v2 state schema) carry them as optional fields:

```ts
explanation?: { [metric_id]: string },
model?:      string,
perf?:       { [perf_field_id]: number },
attachment?: string,
transcript?: Turn[],
```

`explanation` holds the judge's rationale per metric. `model` is the model id that produced the rep, taken from the response. `perf` stores runtime numbers keyed by perf field id, with defaults that include `latency_s` and `cost_usd`. `attachment`, singular, is a relative path to that rep's output screenshot. `transcript` is the list of turns, each with a `role` and `content`.